**Summary Indexed Documents**

Summary Indexed Documents is an advanced approach to Retrieval-Augmented Generation (RAG), the practice of retrieving relevant material for a model to use when it answers a query. The Claude Cookbook guide "Summarization with Claude" (August 7, 2024) describes it as operating at the document level: each document is summarized, and the summaries are ranked against the query. Its advantages over traditional RAG techniques apply particularly to large documents and to cases where precise information retrieval is crucial.